# The built-in browser in Claude Desktop

Many tasks include a stretch of web work, such as visiting sites, clicking through pages and filling in forms. Claude Desktop includes a built-in browser so that this part can be handed to Claude while the person keeps their own tabs. It opens beside the conversation, where the person can watch Claude move through each page.

The browser ships with Claude Desktop for macOS, Windows and Linux (beta). Pro, Max, Ultra, Team and Enterprise plans include it, unless the organization's owner has turned it off. While Claude browses, the desktop app has to stay open and online, and that requirement holds even when the task itself runs in the cloud.

A second option, Claude in Chrome, is an extension that lets Claude work inside the person's own Chrome browser. The two differ in three respects:

- **Purpose.** The built-in browser suits work to be handed off. Claude in Chrome suits a page that is already open.
- **Accounts.** The built-in browser uses the accounts that the person signs in to there or imports. Claude in Chrome uses the accounts that the person is already signed in to.
- **Setup.** The built-in browser needs none. Claude in Chrome requires installing the extension.

People on Pro, Max and Ultra plans may also have a third option, a cloud browser, which is in beta.

Any account signed in to inside the built-in browser remains available to Claude for future tasks, so each sign-in there should be chosen with care.